A vending machine restocking app contains a hand-written repair layer that fixes up tool calls before they reach the dispatch system, matching tool names loosely and patching arguments against the definitions. The developer would like the calls to match the definitions in the first place.

Strict tool use in the Claude API addresses this. The `strict` property makes tool names and inputs follow your tool definitions. Set it on the restock tool's definition:

```json
"strict": true
```

Four tool types lack it: `mcp_toolset`, `computer_toolset_20260801`, `browser_toolset_20260801` and the wait tool, which answers with a 400 error.

One combination is also ruled out. A user-defined tool with `strict: true` can't list a code execution caller, such as `"code_execution_20260120"`, in `allowed_callers`. If sandboxed code needs to call the restock tool, that tool can't be strict.